**Q: A teammate told me a custom skill for Claude has to ship with some Python scripts or it isn't valid. Is that true?**

It isn't. In the Claude Skills Cookbook, a custom skill is a folder, and the only piece marked as required is `SKILL.md`, which holds the instructions for Claude. Code and supporting files are optional:

```
my_skill/
├── SKILL.md           # Required: Instructions for Claude
├── scripts/           # Optional: Python/JS code
│   └── processor.py
└── resources/         # Optional: Templates, data
    └── template.xlsx
```

The `scripts/` directory is for Python or JS code when the skill needs it, and `resources/` is for templates and data such as a `template.xlsx`. Notebook 3 of the cookbook, `03_skills_custom_development.ipynb`, goes further into building custom skills.